**Our cost dashboard only logs `input_tokens`. Is that enough now that we use prompt caching on the Claude API?**

No. With prompt caching, `input_tokens` counts only the uncached tokens, which are billed at full cost. The Claude API Python SDK reports cache activity in two more fields on `response.usage`, so log all three:

```python
usage = response.usage
print(usage.cache_creation_input_tokens)  # written to the cache
print(usage.cache_read_input_tokens)      # served from the cache
print(usage.input_tokens)                 # uncached
```

Tokens in `cache_creation_input_tokens` were written to the cache and cost about 1.25x. Tokens in `cache_read_input_tokens` were served from the cache at a reduced price, and that price differs by model, so a single multiplier won't work across every model you run. These three fields are also how you confirm that caching is working at all.